The AI Fluency Framework is designed to remain relevant as AI systems continue to evolve. Its four core competencies, the 4Ds (Delegation, Description, Discernment, and Diligence), are meant to provide a lasting guide for working with these systems. The Claude Academy course "AI Fluency: Framework and Foundations" states this design goal among the key takeaways of its conclusion.